Two requests reached Nadia, an Owner of a Claude Enterprise organization, on the same morning. A pilot team has finished its project and no longer needs the program that Anthropic issued to the company. Separately, one analyst on another team is moving to sales and should stop having it while his teammates carry on.

Both come down to how a grant (an Anthropic-issued program) is delivered in Claude Enterprise: it is attached to a custom role, and the role is assigned to groups. For the pilot team, Nadia opens the custom role from Organization settings > Roles, goes to the Models tab, clears the grant's box in the Grants section and saves, which removes access through that role. For the analyst, she leaves the box checked and takes him out of the role's groups. Changing a role's grants requires an Owner or Primary Owner.